**Worked example: one ClickHouse project, three skills**

Suppose a developer has added the ClickHouse Best Practices plugin from Claude's marketplace and is building a Node.js application that stores its data in ClickHouse. The project passes through three stages, and each one matches the description of a different skill in the plugin.

**Stage 1: design.** The developer cannot decide between two ingestion patterns and is also unsure how to model the data. This is the territory of clickhouse-architecture-advisor. According to its description, that skill must be used when designing ClickHouse architectures, when selecting between ingestion or modeling patterns, and when translating best practices into workload-specific system designs.

**Stage 2: review.** With a draft schema and several queries written, the developer asks for a review. The clickhouse-best-practices skill says it must be used for reviews of ClickHouse schemas, queries or configurations. Its description states that it holds 31 rules that have to be checked before recommendations are provided, and it directs Claude to read the relevant rule files and cite specific rules. The architecture advisor from the first stage is described as complementing this skill.

**Stage 3: application code.** The developer now connects the application through the ClickHouse Node.js client, the package `@clickhouse/client`, and wants help configuring the client and pinging. The clickhouse-js-node-coding skill is meant for a user who is building against that client, and its purpose is writing idiomatic application code with it.